**I'm building a custom role on our Enterprise plan and can't find Code Review among the capabilities. Am I missing a setting?**

You haven't missed anything. Code Review for Claude Code, which analyzes GitHub pull requests and leaves inline comments on the issues it finds, is not available to add to a custom role at this time.

The feature is turned on at the organization level. On Team and Enterprise plans, an Owner or Primary Owner enables Code Review once for the organization and selects which repositories to include. That person also needs permission to install GitHub Apps in the GitHub organization. Organizations with zero data retention enabled can't use Code Review.